**`name` and `description` in a Claude Code skill**

A Claude Code skill is a `SKILL.md` file that opens with YAML frontmatter. Its optional `name` field sets the command name shown in the `/` menu and falls back to the skill's directory name when absent. The `description` field states what the skill does and when to use it, and Claude reads it to decide when to apply the skill. It is the only recommended field. Without it, Claude Code takes the first non-empty line of the markdown content as the description.

```yaml
---
name: api-conventions
description: API design patterns for this codebase
---
```